# Reference card: slash commands in Anthropic's financial services plugins for Claude

Anthropic's financial services plugins add Skills to Claude. A Skill is a capability for a specific task, and the ones below can be called by a name that begins with a slash. Words in square brackets are placeholders for your own input. The list shows examples of the Skills that become usable once the plugins are added.

| You need | Skill |
|---|---|
| A comparable company analysis | `/comps [company]` |
| A DCF (discounted cash flow) valuation model | `/dcf [company]` |
| A post-earnings update report | `/earnings [company] [quarter]` |
| A one-page company profile | `/one-pager [company]` |
| A draft investment committee memo | `/ic-memo [project name]` |
| Deals sourced against your criteria | `/source [criteria]` |

Four of these take a company name, and `/earnings` also takes a quarter. The remaining two differ: `/ic-memo` expects a project name, while `/source` expects the criteria that deals should meet.

A further command, `/ppt-template`, serves customization rather than analysis. It teaches Claude your firm's branded PowerPoint layouts.

Remembering these names is optional. The plugins activate automatically once added, and their Skills are applied whenever they are relevant to the work at hand. Manual invocation is available for the times you want a specific Skill: during your session, type "/" or click the "+" button.